**Q: I'm writing a sync job for our Claude plugins. My plan is to delete anything in the organization that our CI pipeline didn't upload, since those must be leftovers. Safe?**

No. Anthropic's documentation for Delete Plugin in the Claude platform's beta organization Plugins API warns against exactly this: "Do not delete a Plugin only because your pipeline did not create it: a member or an administrator might have added it in claude.ai."

A Plugin that your job doesn't recognize may therefore be one that a person added by hand. The mistake would be lasting, because `DELETE /v1/organizations/plugins/{plugin_id}` permanently deletes the Plugin and every version it holds, whether it belongs to the organization or to a member.